Two requests have landed on the desk of an operations analyst at a hotel group. The annual report needs a polished chart of occupancy by season. The regional managers want something they can filter themselves to see their own properties.

Claude's Data plugin separates these into two commands. `/create-viz` makes Python visualizations, and the plugin's marketplace listing describes its visualizations as publication-quality, which suits the report chart. `/build-dashboard` builds interactive HTML dashboards with filters and charts, which suits the managers who want to narrow the view on their own. The output format is the practical difference: one command works in Python, and the other produces HTML. The analyst would use `/create-viz` for the annual report and `/build-dashboard` for the regional managers.